The head of a marketing agency asks her technician which model answers when staff use Claude in the agency's Slack workspace, since she does not recall anyone choosing one. The technician checks `settings.model` on the Anthropic Terraform provider's `anthropic_beta_claude_tag_slack_workspace` data source.

`settings.model` is a read-only string giving the model Claude uses. It can be a model identifier or the name of a model line, so the technician should be ready for either form. The nearest settings level that sets it decides. When no settings level sets it, Claude uses the product's default model. Since a plain read returns only what the workspace itself stores, the technician sets `include_inherited = true` to take the organization's Slack defaults into account, and checks `sources.model` for the level the value comes from.